`enforcement_action` tells you whether Anthropic took an action before it sent a Safety Case, its request to investigate messages in Enterprise Frontier Safeguards (beta). The field in the Safety Case file is either `null` or an object whose `type` names the action. Alert on any value other than `null`. The `null` form looks like this:

```json
"enforcement_action": null
```